# Worked Example: One Schema, Two Dialects in MCP

The Model Context Protocol (MCP), specification 2026-07-28, uses JSON Schema for validation throughout the protocol. A dialect is the version of JSON Schema whose rules apply, and the `$schema` field declares it.

**Step 1: write the schema with no declaration.** This object requires a `name` string and allows a non-negative integer `age`:

```json
{
  "type": "object",
  "properties": {
    "name": { "type": "string" },
    "age": { "type": "integer", "minimum": 0 }
  },
  "required": ["name"]
}
```

Because `$schema` is absent, the dialect defaults to JSON Schema 2020-12. Implementors are RECOMMENDED to use this dialect, and every implementation MUST support at least 2020-12.

**Step 2: declare a different dialect.** A schema MAY include `$schema` to select something other than the default. This version declares draft-07:

```json
{
  "$schema": "http://json-schema.org/draft-07/schema#",
  "type": "object",
  "properties": {
    "name": { "type": "string" },
    "age": { "type": "integer", "minimum": 0 }
  },
  "required": ["name"]
}
```

Only the `$schema` line was added, sitting beside `type`, `properties` and `required`.

**Step 3: check support.** The mandatory minimum is 2020-12, so draft-07 counts as an additional dialect. Implementations SHOULD document which additional dialects they support, so check that list before relying on the second form.

**A separate schema to keep distinct.** The protocol's own messages and structures are defined in a TypeScript schema, `schema/2026-07-28/schema.ts` in the modelcontextprotocol/specification GitHub repository, and that definition is the source of truth. A JSON Schema version, `schema.json`, is automatically generated from it for use with automated tooling.